`linking-test-cases` is a component of the Quality Supervisor plugin in the Claude marketplace. It links a repository's autotests to Qase test cases by meaning. According to the listing, it first proposes a mapping for confirmation, then writes the confirmed case IDs into the test code. The IDs are written in each Qase reporter's own syntax.